# A working session with the Skills Cookbook, in order

This sequence follows `skills/CLAUDE.md`, the Claude Code guide to the Skills Cookbook in `anthropics/claude-cookbooks`, from setup to a verified file. The cookbook's notebooks use Claude's Skills feature to create Excel, PowerPoint and PDF documents.

**First: credentials.** Copy the example file and add your key. `ANTHROPIC_API_KEY` is required in `.env`. `ANTHROPIC_BASE_URL`, shown in the guide as `https://api.anthropic.com`, is optional and applies to advanced examples if you use a proxy.

```bash
cp .env.example .env
# Edit .env and add your ANTHROPIC_API_KEY
```

**Second: the kernel.** Always point the notebook at `venv`, the project's virtual environment, because a different interpreter supplies the wrong dependencies. VSCode users go through Cmd+Shift+P → "Python: Select Interpreter" → venv. Jupyter users go through Kernel → Change Kernel → venv.

**Third: the new section.** Model it on `01_skills_introduction.ipynb`. It needs a setup cell holding imports and beta headers, a demonstration of the API call, response handling and file download, and error handling examples. Adding a section also means updating the `docs/skills_cookbook_plan.md` checklist.

**Fourth: the download test.** Run the generating cell and look for a `file_id` in the response. Fetch the output with the `download_all_files()` helper from `file_utils.py`, verify that the file landed in the `outputs/` directory, and open it in its native app as the last validation.